**Which Safety Cases API failures to retry later**

Waiting and then sending the request again is the right response to two status codes from the Safety Cases API: 429 and 503. If your code runs on Claude Models on Google Cloud (Anthropic managed) or Claude Platform on AWS, pair the later retry with pacing, so that your requests to read flagged messages (called message reads) stay inside the rate limit that applies to them.